**`anthropic-user-profile-id` has no effect on Bedrock attribution**

`anthropic-user-profile-id` is a request header for the ID of a user profile, which ties a Claude request to an end customer. Amazon Bedrock doesn't read it. A request whose only copy of the ID is in this header goes unattributed, and you shouldn't count on an error to reveal the gap. Since the SDK client for the Claude API writes the ID to this header, keep that client away from Bedrock and send a `user_profile_id` body field instead.